A user who selects "Link your Claude organization" is taken to a route that the application itself runs, and that back-end route starts the approval. Anthropic's sample names it `/claude/billing/link`:

```html
<a class="claude-button" href="/claude/billing/link">
```

The value sits in the `href` of the Claude Linked billing button. It is separate from the sign-in button's target, `/auth/claude` in the matching sample, which starts a sign-in instead. Both belong to Claude Platform OAuth, a beta that might not be suitable for production use.